# Decision guide: does the Claude Platform IP allowlist cover this traffic?

IP allowlisting (beta) denies covered requests whose public IP address is outside the ranges your organization has listed. Before relying on it in a Claude Platform organization, check each kind of traffic with these questions.

**Is someone opening the Claude Console?** UI access to the Console is restricted by the list.

**Is the call going to one of these Claude API endpoints?** Messages, Message Batches, Token counting, Models, Files, and Skills are covered. The check applies whether the caller uses an API key or a Workload Identity Federation token, which is a short-lived token used instead of a key.

**Is the call going to Claude Managed Agents?** Requests to the Agents, Sessions, Environments, Vaults, and Memory stores endpoints are covered, again with either credential type.

**Is the traffic networking inside the Managed Agents runtime?** That isn't covered. The allowlist examines requests to the endpoints, not the agents themselves.

**Is it an organization API?** The Admin API and the Compliance API are covered when the key covers only this organization. Claude Enterprise organizations follow the same rule for these two APIs under their own allowlist.

**Does the workload reach Claude through a cloud provider offering?** The allowlist doesn't apply to these four.

| Traffic | Allowlist applies? |
|---|---|
| Claude Console UI | Yes |
| Messages, Message Batches, Token counting, Models, Files, Skills | Yes |
| Agents, Sessions, Environments, Vaults, Memory stores | Yes |
| Admin API, Compliance API | Yes, with a key covering only this organization |
| Managed Agents runtime networking | No |
| Claude in Amazon Bedrock | No |
| Claude Platform on AWS | No |
| Claude Models on Google Cloud | No |
| Claude in Microsoft Foundry | No |